A developer building a code review bot on EKS notices that every pod already has a token file, with its path in `AWS_WEB_IDENTITY_TOKEN_FILE`, and considers reusing it to sign in to the Claude API.

That file is the wrong token. The EKS pod identity webhook projects it automatically when it detects the `eks.amazonaws.com/role-arn` annotation. It is the IRSA (IAM roles for service accounts) token, it carries `aud: sts.amazonaws.com`, and it exists for AWS role assumption and AWS API calls.

The Workload Identity Federation exchange with Anthropic needs a second token, projected with the Anthropic audience and mounted at a dedicated path. The volume in the Pod spec looks like this:

```yaml
volumes:
  - name: anthropic-token
    projected:
      sources:
        - serviceAccountToken:
            audience: https://api.anthropic.com
            expirationSeconds: 600
            path: token
```

The pod then holds two tokens, one for AWS and one for Anthropic.